**When an AI gives me a confident, neatly structured answer with citations, I assume it's reliable. That's fair, right?**

Those qualities don't settle the matter. The Claude Academy tutorial "Can you trust what AI tells you?" starts from exactly your situation: you put a question to an AI, and what comes back sounds sure of itself, is well organized, and may even carry citations. The video then asks whether you can trust that answer, so it leaves the question open even when the reply looks polished. What it offers in place of your assumption is the idea that trust is a dial you turn, along with guidance on setting your own level of scrutiny.